**Review cases closed by a customer's response**

A review case can be closed by a customer's response sent through the Claude Compliance API, and that closure is entered in the activity feed (`GET /v1/compliance/activities`). An ID starting with `rvc_` in `case_id` identifies the case. What the customer concluded about the whole case goes in `determination`, which reads "violation", "no_violation" or "unspecified", or is null if the response gave none. The activity type for this event is `compliance_review_case_responded`.